Alex Halliday, CEO of the marketing content platform AirOps, describes great organic content as a balancing act. In Anthropic's case study on AirOps he said: "There is always a healthy tension in great organic content. It needs to be a balance between brand, performance, and information gain. Most models fail to strike that balance, either struggling with creativity or instruction adherence." The claim about most models is his own assessment.